After weeks of brainstorming, an industry scientist still has no project and worries that narrowing down will kill her best ideas. The Parameter Fixation Strategy, part of the scientific-problem-selection skill in Anthropic's Bio-Research plugin, argues the reverse. Its lesson is that "Constraints don't limit creativity—they focus it." The skill draws this from Illumina's sequencing approach of many short reads, which at first seemed inferior to long reads yet spurred assembly algorithms and applications such as RNA-seq, ChIP-seq and ATAC-seq. The practical step for someone who feels stuck is to fix one parameter, meaning one of the choices that define a project, such as the system, question, method or application, and watch resourcefulness emerge.